**Annotated listing: the `budget` argument on a Claude Managed Agents session (Python SDK)**

Claude Managed Agents lets a developer attach a session budget, a hard ceiling on a session's list cost (its consumption priced at public list rates). The listing below creates a session capped at $25.00. `client` is a Python SDK client, and `AGENT_ID` and `ENVIRONMENT_ID` identify an agent and an environment created earlier.

```python
session = client.beta.sessions.create(
    agent=AGENT_ID,
    environment_id=ENVIRONMENT_ID,
    budget={                                                       # (1)
        "type": "limit",                                           # (2)
        "max_list_cost": {"amount": "2500", "currency": "USD"},    # (3), (4)
    },
)
```

**(1)** The field is optional, but this call is the only chance to supply it. A session created without a budget cannot gain one later: the attempt is a 400. The same door closes after a removal, because a removed session budget can never be added back. To keep a session capped at a different level, change the cap and leave the budget in place.

**(2)** `type` has nothing to choose from. It is always `"limit"`.

**(3)** `amount` counts minor units of the currency, so `"2500"` means 2,500 cents, or $25.00. By the same rule `"500"` is $5 and `"50"` is fifty cents. The value must be an integer written as a string, above zero, with no leading zeros. A decimal form such as `"25.00"` is rejected. The API takes a string here so that float rounding never touches the amount.

**(4)** `currency` is an uppercase ISO-4217 code, and `USD` is the only one supported.